A step of the Claude Enterprise admin setup checklist that was delegated to a teammate can have that delegation cancelled. The Claude Compliance API records the cancellation in its activity feed, available through `GET /v1/compliance/activities`, and states which checklist step was affected in a string field called `step`. The original handover is logged as `admin_setup_checklist_step_delegated`, while the cancellation is logged as `admin_setup_checklist_step_delegation_cancelled`.